Nadia runs a small bakery and is thinking about adding a catering service. Her ideas sit on sticky notes and napkins, and her business partner can't make sense of them. She wants one surface where both of them can see how the pieces relate.

Claude Whiteboards fits this need. It is a shared board for thinking through ideas with Claude, available in beta on Pro, Max, Ultra, Team, and Enterprise plans. Nadia can talk, type, or sketch, and Claude organizes her ideas into diagrams, flows, and groups, drawing them with shapes, arrows, and sections.

A whiteboard is an artifact that she, her partner, and Claude work on together, and anyone on the board can rearrange what's there. When Nadia wants to return to it later, she looks in the Artifacts tab, where every whiteboard she creates is saved.